Operations lead Gareth needs a slide deck that summarizes customer survey results in his company's visual style. He has saved two separate approaches in Claude, one for sorting feedback into patterns and priority requests and one for brand colors and layouts. His plan was to run two chats and merge the results by hand.

That workaround is unnecessary. Both saved approaches are Claude skills, packages of expertise for a type of work, and skills combine automatically when a task requires multiple areas of expertise. They coordinate without the user specifying each one.

Gareth makes a single request for a branded deck analyzing the survey responses, and the feedback analysis skill and the brand skill can work together on it. Skills are available on Free, Pro, Max, Ultra, Team and Enterprise plans, and Code execution and file creation must be turned on.